**Q: I want to test my MCP server with a question like "How many open issues does the engineering team have right now?" It's realistic, so it should be fine, shouldn't it?**

It is a poor question by the standard of the MCP Server Evaluation Guide, part of the mcp-builder skill in Anthropic's anthropics/skills GitHub repository (`skills/mcp-builder/reference/evaluation.md`). The guide uses nearly that question as its example of an answer that changes over time:

```xml
<qa_pair>
   <question>How many open issues are currently assigned to the engineering team?</question>
   <answer>47</answer>
</qa_pair>
```

The recorded answer of 47 stops being correct as issues are created, closed or reassigned. The question depends on "current state", which is dynamic, whereas the guide wants answers drawn from stable, stationary data.